An "Edit team" form in an e-learning company's admin console has three fields: title, roles and people. The developer plans one save request that sends all three to Claude Enterprise.

The Admin API's update call covers only the first. `POST /v1/organizations/rbac_groups/{rbac_group_id}` can change a group's `name` and nothing else, so it attaches no roles and alters no membership. In the Anthropic Python SDK:

```python
import anthropic

client = anthropic.Anthropic()

group = client.beta.organization.rbac_groups.update(
    "rbac_group_01UvWxYzAbCdEfGhIjKlMn", name="Platform Engineering"
)
print(group.name)
```

An Enterprise Admin API key with `write:rbac_groups` is required. Changes to the people field go through `members.add` and `members.remove` under `client.beta.organization.rbac_groups`, as separate calls. The form should also disable renaming when `source_type` is `scim`. The identity provider owns those groups, and a rename returns 400.